Every time Owen asks Claude Code for an orchestrated review, he types "please use only a few agents" at the end of the prompt. He would like that preference to stick without repeating it.

The size guideline does this. It tells Claude how many agents to aim for when it writes a dynamic workflow, the script that coordinates many subagents. Choosing `small` (fewer than 5 agents) keeps runs lean:

```
/config workflowSizeGuideline=small
```

Owen should not treat it as a hard limit. Claude Code passes the guideline to Claude as advice, not a cap, so if he later writes a prompt that calls for a different scale, the prompt overrides it. Separately, the runtime's own agent caps continue to apply whichever guideline value he picks.